The "referee price" is a check that the Claude Code Migration Kit's `code-migration` skill tells Claude to make before kicking off translation. It asks whether the target language's typecheck is cheap. If so, Step 4 (compile) dissolves into Step 3 (translate everything). The dissolve edit is the human's act at the gate: Claude asks the human to remove the relevant denies from `settings.json` and never edits that file itself.